A farm machinery dealer runs a repair assistant that answers from tractor manuals. Answers about recent models arrive with page references, but the 1970s manuals, which staff photocopied into PDF years ago, never produce one, even though the requests are built identically.

The difference lies inside the files. The citations feature of the Claude API, which returns the passages supporting each claim, handles a PDF by extracting its text and splitting it into sentences. A scan with no extractable text holds only pictures of pages, and Claude can't cite images, so nothing in that file is citable.

The PDF document type is meant for PDF files that have text content. Where the dealer has a typed copy of an old manual, that text can go in as a plain text `document` block with `"citations": {"enabled": true}`, and it becomes citable by character position.